For prospecting inside Claude, one marketplace connector lists the tools `ai_prospecting` and `ai_prospecting_field_glossary`. Its research and enrichment tools are `account_research`, `contact_data_enrichment`, `deanonymize_emails`, `match_person`, `match_company` and `detect_warm_intros`. All eight belong to the Onfire connector, which brings Onfire's revenue intelligence for technical-buyer go-to-market work into Claude.